**One response came back with `wait` plus another tool call. Block first, or run the other tool? (Claude async tools, Python)**

Don't block. On the Messages API, `wait` is the tool Claude calls to pause for a background result, and your application does the pausing by holding back its answer. Hold only when the response calls nothing but `wait`. Otherwise use a limit of 0, which just picks up calls that have already finished.

```python
limit = 0
if all(call.name == "wait" for call in calls):
    timeouts = [call.input.get("timeout_seconds") for call in calls]
    limit = min([MAX_WAIT_SECONDS, *(t for t in timeouts if isinstance(t, int))])
futures.wait(running.values(), timeout=limit, return_when=futures.FIRST_COMPLETED)
```

Here `MAX_WAIT_SECONDS` is your `max_wait_seconds` value and `running` holds the background futures. A real hold ends as soon as one running call finishes, or at the smallest of that value and each integer `timeout_seconds`.